Tomás is a clinical researcher who has never used an AI tool for work. Most AI training he has come across seems aimed at programmers, and his schedule leaves him only short gaps between meetings. The Claude Academy course AI Fluency for Scientists (beta) is written for people in his position: working scientists in the life sciences, whether their work is at the bench, computational or clinical. It requires no AI experience. The format also suits his fragmented day, because each lesson takes between 2 and 7 minutes, so he can finish one in a ten-minute break. He will spend little of that time only reading, since most of the lessons are hands-on exercises that he carries out in Claude.